**A session without the team's shortcuts**

Marcus teaches a coding workshop. His Claude Code setup is full of skills and commands collected over months, and he wants tomorrow's demo to run without any of them. His first idea was to move the files elsewhere and restore them afterwards.

Claude Code has a CLI flag that removes the need for that shuffle. `--disable-slash-commands` disables all skills and commands for the session it starts:

```bash
claude --disable-slash-commands
```

Although the name mentions only slash commands, skills are turned off as well. The flag takes no value and covers all of them together, so it is not a way to switch off a single skill. Because its scope is that one session, Marcus uses it for the demo and leaves it off when he returns to his regular work.